**Identifying a read-only block entry in Claude Tag**

When an audit of a Claude Tag Bundle turns up a domain entry with an `action` of `{"type": "block"}` and `read_only` set to `true`, the response can't reveal whether approval is involved. Approval-gated entries are presented as block entries, they refuse matching requests the same way, and they have no marker of their own. Such a result from the beta Claude Tag API, which serves only Claude Enterprise organizations, may be an entry with an approval requirement or some other read-only block entry.